`/brand-voice:enforce-voice` is a slash command in the Brand Voice plugin, which Tribe AI built for Claude Cowork. Its stated description is "Apply brand guidelines to content creation." The command takes one argument, a content request, and its frontmatter declares the hint shown to the user:

```
description: Apply brand guidelines to content creation
argument-hint: "<content request>"
```

When the command runs, it has Claude load the user's brand guidelines and apply them to the request passed in `$ARGUMENTS`.